**`cleanupPeriodDays` and Code tab sessions under the HIPAA configuration**

`cleanupPeriodDays` sets the inactivity period after which Claude Desktop can delete local sessions in its Code tab, once the HIPAA configuration (the unified one or the earlier one) is applied to the organization. Starred sessions are not exempt. Deletion has three conditions: Claude Desktop must be running, must be online, and must be signed in to the organization as the developer who owns the sessions.